At a game studio, a producer named Elin is handed an opaque ID for a container of agent memories on Amazon Bedrock and wants to know what it holds. She asks a developer to pull out whatever human-written labels exist for it.

The developer uses the `anthropic_beta_bedrock_memory_store` data source from the Anthropic Terraform provider, which retrieves a memory store, a named container for agent memories. Three read-only attributes answer Elin's question. `name` is the store's human-readable name. `description` is free text about what the store contains, and it is an empty string when unset. `metadata` is a Map of String holding key-value pairs for the user's own use.

```hcl
data "anthropic_beta_bedrock_memory_store" "mystery" {
  memory_store_id = "memstore_..."
}

output "has_description" {
  value = data.anthropic_beta_bedrock_memory_store.mystery.description != ""
}
```

The check compares against `""` rather than null, since that is how an unset description appears.